An operations engineer, Priya, is reviewing a request from colleagues who want an assistant to change records in the Conviso Platform. Her question is simple: in what ways can it make changes, and is the set of possible changes open-ended?

The Conviso MCP Server, a Claude marketplace plugin that exposes the Conviso Platform to MCP clients (applications that call an MCP server's tools), offers write tools in two forms. The first is a generic mutation engine, a mutation being an operation that changes data. The engine is allowlisted, so it works from a permitted set, and it has three operations: list, describe and execute. The second form is a group of curated shortcuts for the most common writes, such as changing an issue's status or creating a ticket.

Priya's review therefore has two things to examine: the allowlisted engine and the shortcuts.